The experimentation skills of GrowthBook Skills, a plugin in the Claude marketplace, walk users through designing A/B tests that the listing calls statistically rigorous. The guidance runs from hypothesis framing and metric selection to sample-size estimation, and the skills then hand off a launchable spec. To plan an A/B test, a user runs:

```
/growthbook:experiment-design
```